**What's the shortest way to explain Claude Projects versus Skills to my team?**

Anthropic's own summary, from its March 5, 2026 guide "Skills explained," is a pair of phrases. Projects say "here's what you need to know." Skills say "here's how to do things." A Project holds documents and context, and it gives you a knowledge base that you work within. A Skill is a folder of instructions, scripts and resources that Claude loads when relevant, and Skills give capabilities that work in any conversation and any project. The distinction covers both content, background knowledge versus procedure, and reach, one project versus everywhere.